**Q: Where's the HTTP status on a page fetch result? I tried `status` and `body` in my TypeScript Agent SDK code and neither exists.**

The names are different. The `WebFetch` tool returns a `WebFetchOutput`, where the fetched content is in `result` and the HTTP status is in `code` (a number) and `codeText` (a string). The remaining metadata fields are `bytes`, `durationMs` and `url`. The one optional member is the `artifactRead` object, Claude Code's own record of an artifact read, which your code doesn't need to act on.

```typescript
type WebFetchOutput = {
  bytes: number;
  code: number;
  codeText: string;
  result: string;
  durationMs: number;
  url: string;
  artifactRead?: {
    slug: string;
    ver?: string;
    seeded?: false;
  };
};
```